**Q: My feature is too involved for one prompt to Claude. What are my options for structuring it?**

When a user task can't be completed by Claude in a single request, there are two strategies for an app built with the Claude API: workflows and agents. A workflow is a series of calls to Claude that follows steps you decided on ahead of time. An agent hands Claude a goal and a set of tools, and Claude works out how to reach the goal with them. Both address the same problem, which is a task too large for one request. Pick between them based on how well you understand the task you'll be giving Claude.